**Moving the effort slider and switching ultracode**

On the Claude Code slider shown by a bare `/effort` command, Left steps down one effort level and Right steps up one. Tab flips ultracode on or off for the current session, provided the slider is offering ultracode. From v2.1.284 onward, these behaviors are available as actions in the `EffortSlider` context, named `effortSlider:decreaseEffort`, `effortSlider:increaseEffort` and `effortSlider:toggleUltracode`. A `~/.claude/keybindings.json` entry on such a version could look like this:

```json
{
  "bindings": [
    {
      "context": "EffortSlider",
      "bindings": {
        "h": "effortSlider:decreaseEffort",
        "l": "effortSlider:increaseEffort"
      }
    }
  ]
}
```